**Q: We set up Claude Tag for our Slack workspace in claude.ai a while ago. If I now manage it with Terraform and only specify a couple of settings, the rest stay as they are, right?**

No. A Slack workspace can already store Claude Tag settings, for example from claude.ai, and the first apply of the Anthropic Terraform provider's `anthropic_beta_claude_tag_slack_workspace` resource clears the ones that `settings` leaves out. This covers the stored `enabled`, `instructions`, `model`, `environment_id` and `guest_policy`.

Two details make this easy to miss. The Terraform plan does not list the values that will be cleared, so reviewing it gives no warning. A cleared setting also becomes inherited, and its old value cannot be restored. Any stored value you want to keep has to appear in `settings` before that first apply.